**Q: I asked Claude for a picture of a golden retriever on a beach for my birthday card. Isn't it supposed to work like the AI art generators?**

No. Claude doesn't generate photos or illustrations the way image-generation tools do, so a photo of a dog on a beach is a job for one of those tools.

Claude's visual abilities lie elsewhere. It can build diagrams, charts, and interactive visuals directly in the conversation using HTML and SVG, a feature that is in beta on Claude web and desktop and is meant to assist with your understanding. Claude can also view and analyze images that you upload. If you already have a photo of your dog, you can upload it and ask Claude about it.